**Keeping environment variables from adding a second credential in C# and Go**

A credential found in the environment can go out next to an `X-Api-Key` header that you set manually in an Anthropic SDK for Claude API version `2026-10-21`. In Go, a key from `ANTHROPIC_API_KEY` is stopped by deleting its header:

```go
option.WithHeader("X-Api-Key", apiKey),
option.WithHeaderDel("Authorization"),
```

In C#, values from `ANTHROPIC_API_KEY` and `ANTHROPIC_AUTH_TOKEN` are stopped by nulling two `ClientOptions` properties beside `ExtraHeaders`:

```csharp
ApiKey = null,
AuthToken = null,
ExtraHeaders = new Dictionary<string, string> { ["X-Api-Key"] = apiKey },
```